Each caching factor that Anthropic reports for its SWE-bench Pro coding subset comes from re-pricing recorded token counts. It expresses how much more a run on the Claude Platform would cost without prompt caching. The numerator charges every input token at the input price and leaves output tokens unchanged. The denominator is the cost as a customer's organization is metered: each request's prior prompt as a cache read and its new tokens as a 5-minute cache write. A task's first request is priced as a cache write. The counts come from Claude Opus 5.5 and Claude Sonnet 5.5 runs over 478 problems.